**Does a worker built with the SDK respect tool approvals and denials on a self-hosted Claude Managed Agents server, or does it just execute whatever shows up?**

That depends on the SDK version it was built on.

- **Latest version:** when a tool call needs approval, the worker holds it until the approval comes. A call that a policy denies is never run.
- **Earlier versions:** the worker runs each tool call the moment it arrives.

So an older worker doesn't pause for approval, and it doesn't skip denied calls. If you write your own SDK worker for production use with a self-hosted server, build it on the latest SDK version, and rebuild any worker that still uses an earlier one.